Cheaper attempts and proportionally fewer solves cancelled out in Anthropic's coding runs on the Claude API, leaving no improvement in cost per solved task. In those runs a large share of attempts were cut off before finishing, and few of the truncated ones ended in a solve. The cause was a tight cap on `max_tokens`, the request parameter that limits how long a response can be.